The developer of a meal-planning app wants Anthropic to be able to separate each subscriber's Claude API traffic. She starts sketching an export job that would send subscribers' names and contact details to Anthropic, assuming that separation requires knowing who each person is.

That export isn't needed. User profiles let Anthropic tell apart the traffic of end customers, meaning the customers who use Claude through a company's product. An organization doesn't have to share identifying information about its end customers to create user profiles or to use them.

Her work is to create a user profile for each subscriber. Anthropic gives each profile an opaque ID, and the app sends that ID with every request it makes for that subscriber. With this in place, a restriction or a ban can apply to one profile instead of her whole organization.